Rigor and equity are the two grounds given for keeping a tiered math lesson equally engaging for students who are below level. In practice, the scenario and the hook stay identical across the Below, At and Above tiers, and what changes is the supports. Reserving the real-world problems for the upper two tiers and handing the lowest tier procedural drill is ruled out. The instruction is part of rule R2 (standard scope preservation) in `references/math.md` of Anthropic's `k12-lesson-differentiation` skill.